**Q: What is `container_upload`? I saw it among the content block types for Claude API responses.**

A `container_upload` block is the response model for a file uploaded to the container. It is one of the block types that can appear in the `content` array of a message returned by the Claude API's beta Create a Message endpoint (`POST /v1/messages`). The block has two fields: `type`, whose value is `container_upload`, and `file_id`, a string that identifies the file.

```json
{
  "type": "container_upload",
  "file_id": "<file id>"
}
```

When your code loops over the response's content blocks, match on `type` equal to `container_upload` and read `file_id` to learn which file the block refers to.